A grant-writing assistant for small theaters has been switched to `claude-fable-5-2`, yet its effort setting, monthly cost forecast and long system prompt were all tuned while it ran on Claude Opus 5. Three closing steps finish the migration.

Start with a fresh effort sweep: run the app's own evals across effort levels and pick from the results. Effort controls how deeply Claude Fable 5.2 thinks, all five levels are supported, and the default is `high`.

Next, measure cost and latency again to set new baselines. Prices differ, at $8 USD per million input tokens and $40 USD per million output tokens for Claude Fable 5.2 against $5 USD and $25 USD for Claude Opus 5.

Last, review what was carried over. System prompts, skills and other instructions written for earlier models should each be checked against Anthropic's guidance on prompts and harnesses designed for earlier models.